**The Netlify connector for deploying a Claude artifact**

The Netlify connector lets Claude connect to Netlify, take the code of an artifact (such as an HTML portfolio page that Claude built) and deploy it as a live website. The user does no coding. In one prompt, the user can ask Claude to use their Netlify connector to create a new site project, deploy the page, give the URL once it is live, and explain how to update the site later.